Lena, a bootcamp student, is rebuilding the sample data for her recipe app. Claude Code tried to replace the old seed file, and the step came back blocked with `[Destructive or Unwanted Actions]`. She does want the file replaced, but only this once, and she would rather not change any settings.

A single message is enough context for this case. The block came from the server-side classifier in auto mode, which reviews tool calls in place of routine permission prompts. Once Lena has read the blocked call and confirmed it is what she intended, she tells Claude to do it, naming both the action and its target:

```text
overwrite `data/seed.json`
```

This route covers that call only. If replacing the file became a routine job she wanted allowed from now on, she would describe it in an `autoMode.allow` entry instead.